**Organization settings > Git providers**, at `claude.ai/admin-settings/source-control`, is the page where GitHub is linked for Claude Tag. Claude Code shares the page, and one connection serves both products. Until the Claude GitHub App (Claude's own GitHub identity) is installed, a second route leads there from Claude Tag admin settings: on the **Claude's connectors** tab under **Claude's access**, click **Add** and select **GitHub**.